A dental-lab order tracker reaches Claude Enterprise through an MCP tunnel on Kubernetes. Its developer is trimming credentials and assumes that one Secret named `mcp-tunnel` is leftover installation output.

That Secret has an ongoing job. When the install uses the **Setup token** option or the **Your own CA** option, `mcp-tunnel` holds the key of the certificate authority (CA) that renews the server certificate for the stack's proxy, `mcp-proxy`. It must not be deleted under either option.

With a setup token, the setup component runs first during the install and stores its CA and the server certificate there. Anyone able to read the namespace's Secrets can read that CA key.

The third option, **Your own server certificate**, works differently: it runs no setup component and no renewal job, so the team renews the certificate itself before it expires.